A video-rendering shop runs its agent's working environment on its own machines. The operator has started sketching a hand-written loop that checks for jobs, plus side scripts to see figures about the work and to halt it, and wonders whether the client library already covers this.

For self-hosted environments in Claude Managed Agents (beta), the Python and TypeScript SDKs group these calls under environment work:

- `client.beta.environments.work.poller` for polling
- `client.beta.environments.work.stats` for statistics
- `client.beta.environments.work.stop` for stopping work

Alongside them, `client.beta.environments.work.worker(...)` is a factory that returns the self-hosted worker class `EnvironmentWorker`. That class comes from `anthropic.lib.environments` in Python and `@anthropic-ai/sdk/helpers/beta/environments` in TypeScript. The SDK adds `anthropic-beta: managed-agents-2026-04-01` automatically to calls under `client.beta.environments`, so the operator does not set that header by hand.